A project-management agent on Claude Sonnet 5.5 keeps a task checklist near the end of the transcript and overwrites it each turn. It also inserts a style reminder before each call and deletes it afterward. Reasoning from earlier turns keeps disappearing.

Both habits edit content already sent, which invalidates later `thinking` blocks under the Claude API's preserved thinking check. They fall in tier 2, fixable, which covers four causes:

- the tool set changed mid-conversation
- a same-name tool's description or schema rebuilt
- a per-turn reminder injected and then stripped
- tail state re-rendered every turn

The remedy is an append-only approach, in which new content is added and what was already sent stays as it was. For the checklist, which is tail state, the agent appends each updated version as a new turn and leaves the previous one in place. Tier 2 fixes are applied once, and the cause then stops recurring.